"Executor" and "advisor" are the two model roles in a Claude API request that uses the beta advisor tool. The top-level model of the request is the executor, and the model set on the tool definition is the advisor. One rule links them: advisor >= executor. A pair that breaks the rule is rejected with a 400 error. An example pairing is `claude-sonnet-5-6` as executor with `claude-opus-5-6` as advisor.